**What do I do about `organization_requires_own_api_key` when deleting a project through the Compliance API?**

Change the key. This 403 `permission_error` code, found in `error.details.error_code`, applies to deleting a project in the new projects experience or one of its files. The project's organization has settings that let only a key created in that organization delete this kind of project. The project delete's message reads:

```text
The project's organization has compliance settings under which only an API key created in that organization can delete this kind of project. Nothing was deleted.
```

Send the request again with a Compliance Access Key (`sk-ant-api01-...`) that covers only the project's organization. The block comes from organization settings rather than scopes, and the file delete words its message differently.